The Compliance API file content endpoint for Claude Enterprise answers with a chunked binary stream and four headers:

* `Transfer-Encoding: chunked` is always set.
* `Content-Disposition: attachment; filename*=utf-8''<percent-encoded filename>` gives the name in RFC 5987 extended form, for every file name.
* `Content-Type` gives the MIME type recorded for the stored content.
* `Content-MD5` gives the MD5 digest of the served bytes, base64-encoded per RFC 1864.